**Why one confirmation can erase Outlook data for everyone on a device's storage**

All users' Claude for Outlook data in a given storage, such as saved Outlook conversations and writing style data, can vanish at once and permanently even though only one person acted. The action need not take place in Outlook itself, since another Office app counts when it shares Outlook's storage. Removal happens right after that person confirms. The event behind it is a sign-out from the Claude for M365 add-in.